**Two ways a Claude API stream fails in Java**

A streamed response can end badly because an error event arrives or because the connection drops. The Java SDK keeps these apart. The event is caught as `SseException`, or more broadly as `AnthropicServiceException`, which also handles all error responses. The drop is an `AnthropicIoException`, the same class used when a connection fails or the client times out. Code that treats all of these alike can catch `AnthropicException`.

```java
try {
    // read the stream
} catch (com.anthropic.errors.SseException e) {
    // the stream delivered an error event
} catch (com.anthropic.errors.AnthropicIoException e) {
    // the connection dropped
}
```